Developers using a spreadsheet-macro editor complain that its built-in coding helper, powered by Claude Sonnet 5, stops after each small change to ask "Shall I continue?" The product team also wants to use tokens more efficiently.

The shape of the interaction matters here. An autonomous, asynchronous agent that receives a single user turn can differ in token usage and behavior from an interactive, synchronous agent that trades many turns with a person. For coding products on Claude Sonnet 5, three changes maximize performance and token efficiency together. First, set the effort parameter, which trades intelligence against token spend, to `xhigh` or `high` (`high` is the Claude Sonnet 5 default). Second, add autonomous features, for example an auto mode that lets the helper keep working. Third, cut the number of interactions that users must supply before a macro is finished.